`max_tokens` has two suggested values for agents on the Claude API. Use 64,000 as the per-response cap for agentic work, and move up to 128,000, which is the maximum, when a single cut-off attempt is costly. Responses that large should be streamed. A high value does not raise the bill on its own, since charges cover the tokens that Claude actually generates and not the size of the cap.